# Module notes: `answer_client_tools` (Anthropic Python SDK)

This helper takes a Claude API response and, when Claude is waiting on client tools (tools that our code runs), sends the continuation request. `run_tool` is our own function that executes one call and returns a string.

```python
def answer_client_tools(client, tools, messages, response):
    tool_results = [
        {"type": "tool_result", "tool_use_id": block.id, "content": run_tool(block)}
        for block in response.content
        if block.type == "tool_use"
    ]
    if response.stop_reason == "tool_use" and tool_results:
        return client.messages.create(
            model="claude-opus-5-6",
            max_tokens=4096,
            tools=tools,
            messages=[
                *messages,
                {"role": "assistant", "content": response.content},
                {"role": "user", "content": tool_results},
            ],
        )
    return response
```

**The filter.** Only blocks of type `tool_use` get a result. Blocks of type `server_tool_use` represent tools that the API runs, such as web fetch, and they fall through untouched.

**The arguments.** Pass the `tools` list from the original request. If the waiting server tool is no longer defined, the continuation fails with a 400.

**No `extra_text` parameter.** The user message is `tool_results` and nothing more. Callers with further instructions for Claude must wait for the turn to complete and send them in a new user message.

**What callers get, by kind of turn:**

- *Client tools only:* the continuation response.
- *Client and server tools mixed:* the continuation response, by the same path.
- *Server tools only:* the original response, since its result blocks are normally there already.

**Left to the caller.** A server-only turn can return suspended, for example with `stop_reason` `pause_turn`. The helper hands it back unchanged, and the caller re-sends it as-is (using the resumption token if the request enables the Resumable Messages beta). With programmatic tool calling, the continuation must also pass back the `id` from the response's `container` field, which this helper does not do.